A Java developer at a logistics firm built an inventory tool server with the Java MCP SDK and tries to attach it to Claude Code. The server refuses the connection, and its error contains `Unrecognized field "form"`.

The cause is the handshake. Claude Code declares the `form` and `url` elicitation modes when it connects to an MCP (Model Context Protocol) server, and servers built on Java MCP SDK 0.11.0 through 0.17.0 can't parse them. Claude Code's message for this case begins `This server (Java MCP SDK 0.17.0 or older) rejected Claude Code's elicitation capability`, but a server can also fail with its own text, as hers did. Both have the same fixes: upgrade to Java MCP SDK 0.17.1 or later (Spring AI 1.0.7+ or 1.1.6+), or add `"bareElicitationCapability": true` to that server's entry and restart Claude Code, which requires v2.1.281 or later.